Some moves in a chess coaching app need one line of comment, and others deserve deep analysis. The developer has been adding "think harder" or "be brief" to prompts, and he would like the screen to show something while Claude reasons.

Effort and thinking are the platform features for this, and Claude Models on Google Cloud (Anthropic managed) offers both without a beta label. Thinking there includes adaptive thinking, extended thinking, interleaved thinking, preserved thinking and turning thinking off.

Four related features are in beta. Per-message effort is the one to examine for varying depth from move to move. Thinking progress updates and thinking titles are candidates for the waiting screen. Task budgets are the fourth.

Before relying on any of them, he should check the **Availability** section of the feature's page for the models that support it.